With a signing date close, an attorney at a shipping company sees one red finding and one orange finding in a vendor review memo and must decide what each demands of him.

The severity calibration in the vendor-agreement-review skill of Anthropic's commercial-legal plugin defines both. 🔴 Critical means "Don't sign without fixing." It applies to a deal-breaker or to a term on the team's "never accept" list in `~/.claude/plugins/config/claude-for-legal/commercial-legal/CLAUDE.md`, the file holding the team's playbook. 🟠 High means "Strongly push; escalate if they won't move." It applies to a term outside the playbook's stated fallback range, where fallbacks are the positions the team has accepted before.

He therefore holds the signature until the Critical term is fixed, pushes hard on the High term, and escalates it if the vendor refuses to move.